**Q: What counts toward "on-call health" in Anthropic's On-Call Kit?**

On-call health follows incidents and pages week over week. Those counts are split into business-hours and off-hours, and false pages are tracked as well. The On-Call Kit is a reference implementation that puts Claude in a team's incident channel to post first-pass diagnoses, and its `eval/replay.md` file lists on-call health as one of three standing operational metrics tracked weekly. The other two are a rubber-stamp fraction and a "bad change escaped" counter. All three are meant to judge the on-call system rather than any single diagnosis.